**The two ways Claude waits for a late result**

An async tool call on the Claude Messages API has been answered with a `"running"` result and still owes a later one, called a late result. Claude can wait for it by calling `wait`, a tool that the application declares in `tools`, or by ending its turn with a `stop_reason` of `end_turn` and no tool call. A loop has to recognize both, and it can't treat the end of a turn as the end of the work while a call is running. Anthropic's example Python loop shows one policy for each.

*Waiting through the tool.* If `wait` is the only call in the response and work is running, the loop holds it, meaning that it sends no answer yet. The hold lasts until a running call finishes or the time limit passes. One message then carries the wait call's answer and the late results. If nothing is running, there is no hold, and the answer goes out at once. Nor is there a hold when `wait` arrives beside another tool call: that tool's first result would be delayed, so every call is answered immediately.

*Waiting by ending the turn.* No wait call exists to answer in this case. The loop allows up to 30 minutes for a running call to finish and then sends the late results in a new `user` message. If none finishes in that time, the loop ends.

Two other responses end the loop too. One is a finished turn with no call running. The other is a stop for a different reason, such as `max_tokens`, and that response is not added to `messages`.